# First connection after the rollout

Lucia, a computational biologist, keeps her analysis scripts on the lab's server. IT has emailed to say that Claude can now work there, but her app has been open since Monday and she doesn't know where to begin.

What IT enabled is SSH remote sessions in Claude Desktop on third-party (3P), which require version 1.40609.0 or later. In such a session the Claude Code engine runs on the server, and the interface stays on her computer. To start one, Lucia does the following:

1. She quits and reopens Claude Desktop on a device that has the new configuration.
2. In Code, she opens the environment picker.
3. She picks an SSH host, or adds one by entering its address, its port and an identity file.

The lab's server must match an entry in the administrator's `sshHostAllowlist`, which decides which hosts users can connect to.